`/btw`, the Claude Code command for side questions, gained a time limit in non-interactive sessions with version 2.1.299 (October 14, 2026). A side question that was still unanswered after 11 minutes began returning a timeout error. The change was described for non-interactive sessions specifically.